For a command-line study assistant, a developer currently dumps every event from the session as raw JSON, and students have to hunt for the actual explanation. He wants only the words the agent wrote.

In a Claude Managed Agents event stream, the agent's text output arrives in `agent.message` events. Each one has a `content` list of blocks, so the code iterates `event.content`, keeps blocks whose `block.type` is `"text"`, and reads `block.text`. With the TypeScript SDK's `client.beta` calls:

```typescript
const stream = await client.beta.sessions.events.stream(session.id);
// send the user.message here, after the stream is open

for await (const event of stream) {
  if (event.type === "agent.message") {
    for (const block of event.content) {
      if (block.type === "text") {
        process.stdout.write(block.text);
      }
    }
  }
}
```

Tool calls and status changes arrive under other event types, so this branch skips them.